IDC Quanta in Claude can be used for competitive briefs, one of the illustrative uses in Anthropic's article on IDC Research (IDC). In the example, a corporate strategy lead asks Claude for a competitor brief. Claude returns the competitor's positioning, market share, product capabilities and recent acquisitions, cited to IDC's research. The article says a job that used to take a day's worth of research is complete in minutes.